Hannah is a consultant who builds admin tooling for several clients. She has a Plugin cleanup script that works for one client and wants to know which of the others can use it. One client has a Claude Enterprise organization, another has a Claude Console organization.

Her script calls the Delete Plugin endpoint, `DELETE /v1/organizations/plugins/{plugin_id}`, which is part of the Plugins API. That API is available to Claude Enterprise organizations only. Claude Platform organizations, meaning Claude Console organizations, cannot use it, which rules out the second client.

A further exception applies: the Plugins API is also unavailable to organizations with HIPAA readiness enabled. Before Hannah offers the script to any client, she checks two things: that the organization is Claude Enterprise, and that HIPAA readiness is not enabled on it.